Someone holding a suspicious email, text, social message or link can share it for a scam check inside Claude. The promised results are an instant analysis, a clear explanation of the risk, and guidance about the next step to take. These claims come from the McAfee listing in the Claude marketplace, which describes this as how users work with McAfee.